An intern on a publishing team has view-only rights in Agility CMS and asks to connect an AI assistant. Leila, the administrator who manages accounts, has one question: could the assistant give him the power to change things he otherwise can't?

According to its Claude marketplace listing, the Agility CMS MCP server can't do that. The server, which gives AI assistants access to Agility instances, authenticates with OAuth 2.0 against the user's existing Agility account and inherits the permissions that account already has. Read-only users stay read-only, and the server can't escalate access beyond what the account grants. The intern would sign in as himself, and the assistant would be limited to reading. If Leila later wants him to edit, the permission has to come from his Agility account.